A solo developer runs a recipe-planning app on the Claude API. He approved a testing budget, let Claude Code search for speed-ups while he was out, and now wonders whether the fastest variant has already replaced his working setup.

It hasn't. In the `/claude-api latency-optimize` workflow, the user chooses which measured result to apply once the numbers are in. The workflow asks that question at the end, and if it goes unanswered, nothing is applied.

Because he was away, his application's files were left as they were. Each change was made and timed in a copy of the project in a temporary directory, and each comes back as a patch file, timing code included. He can read the measurements and pick the result he wants. Committing needs its own yes from him.